Nadia, a freelance developer, clones a new client's repository into a fresh folder. The Claude Code add-ons she depends on in her other projects do nothing there, and she begins to think about reinstalling them.

Those add-ons are mods, plugin code that adds commands, drawings or behavior changes to Claude Code. When no mod loads in a directory opened for the first time, the cause is that the trust prompt for that directory hasn't been answered yet.

Nadia can clear this up from her shell. She changes into the new directory and starts an interactive session:

```bash
claude
```

The session opens with the trust prompt, and she accepts it. That is the step the mods were missing in this directory.